Claude Haiku has two Active models, which is the status Anthropic gives to models it fully supports and recommends. `claude-haiku-5-5` has a tentative retirement date of not sooner than October 7, 2027. `claude-haiku-4-5-20251001` has a tentative date of not sooner than October 15, 2026. Neither has a deprecation date. These dates cover Anthropic-operated platforms such as the Claude API, and partner-operated platforms follow their own schedules.